A week before launch, an operations engineer at a ticketing startup reviews a prototype agent that worked well in demos on Amazon's cloud. Her checklist has four open questions: who may call the agent, what permissions apply, how to cap a flood of requests, and why the first response after a quiet period is slow.

The AWS Agents plugin, listed in the Claude plugin marketplace, groups this kind of work under production hardening, meaning readying an agent for real use. Its listing names four topics there. Inbound auth concerns checking incoming callers. IAM (Identity and Access Management) concerns permissions on AWS. Rate limiting caps how many requests are accepted, and cold-start tuning targets the delay when an agent starts up. Those four hardening skills match her checklist item for item, and the plugin is at claude.com/marketplace/plugins/aws-agents.